Priya manages a consultancy team that turns out client presentations every week. She has tried letting an AI agent draft the decks, but when she changes its instructions she cannot tell whether the results got better or only different. She wants a hands-on exercise in measuring that.

Eval-Driven Agent Development, a workshop in Anthropic's cwc-workshops GitHub repository, covers this problem. The repository holds materials from Anthropic-run Code with Claude workshops. In this one, participants build an eval, meaning a set of test tasks and graders that score the output, for a Claude Managed Agent that generates slide decks. They then iterate the agent against the eval and see what it reveals.

Priya will find the files in the `eval-driven-agent-development` folder. The materials are not maintained and do not accept contributions, so any improvements her team makes would stay in its own copy.